Test execution and conclusion are the third and fourth parts of the SOX control test workpaper described by the audit-support skill in Anthropic's finance plugin. Test execution records the population's description and size, the selection method and items selected, a pass or fail result for each item with the specific evidence examined, and fully described exceptions. The conclusion gives an overall assessment (effective, deficiency, significant deficiency or material weakness), the basis for it, the impact of any exceptions, and compensating controls considered, if applicable.